At a ski resort, visitors text a PHP concierge bot about lift hours and lessons, and many chats run at once. When one visitor's chat goes wrong, staff can't tell which traced Claude calls belonged to it. The developer considered building a new client for every visitor just to label them.

The Anthropic PHP SDK accepts an OpenTelemetry conversation ID on an individual call instead. It is passed in the `requestOptions` argument, under `openTelemetry` and then `conversationId`:

```php
$message = $client->messages->create(
    maxTokens: 1024,
    messages: [['role' => 'user', 'content' => 'When does the first lift open?']],
    model: 'claude-opus-5-6',
    requestOptions: ['openTelemetry' => ['conversationId' => 'conv_42']],
);
```

Since the ID lives in one call's request options, a single `$client` can serve every visitor. The bot supplies the identifier of the relevant chat, such as `conv_42`, each time it calls `$client->messages->create(...)`.